**"Can you suggest some changes": how Claude reads it**

The phrase "can you suggest some changes" asks, word for word, for suggestions. Claude's latest models, including Claude 4.6 and later, are trained to follow instructions precisely, so they will sometimes respond to it with recommendations and leave the code untouched. This can happen even when the person writing the prompt meant for the edits to be made. In tool use on Claude Platform, these models benefit from explicit direction, either to take the action or to use a specific tool.